**We run Claude Opus 4.8 at `low` effort in a batch classification job. It does precisely what the prompt says and adds nothing. Should it be guessing at what we also meant?**

No, this matches how the model works. Claude Opus 4.8 interprets prompts literally and explicitly, and the effect is stronger at lower effort levels. It does not infer requests you never made, so anything extra you want has to be written into the prompt.

For a job like yours, that trait is mostly a benefit. Literal reading brings precision and less thrash. Claude Opus 4.8 generally performs better for API use cases with carefully tuned prompts, for structured extraction, and for pipelines where predictable behavior matters.